**The role for my scheduled Claude agent has its trust policy and permissions sorted. Does the identity I'm logged in as need something too?**

Your caller needs `iam:PassRole` on that role. On Claude Platform on AWS, Managed Agents scheduled deployments (beta) create each session as the IAM role in the agent's `execution_identity` field, and the IAM principal that sets this role on the agent must hold that permission.

No managed policy grants `iam:PassRole`, so having one attached does not cover you, and the permission has to be granted another way. The role must also be in the same AWS account. Arrange this before you create the agent, since agent creation is the only time the role can be set.